**Why a syllabus alone won't yield a finished outline**

Handing over only a syllabus will not get a law student a populated outline from Anthropic's claude-for-legal Law Student Plugin. The rules have to come from the student, drawn from class notes and the casebook. What the plugin contributes is the frame, consisting of a tree of topics, slots for sub-topics and placeholders for cases, together with Socratic questions as the blanks are filled. New outlines and extensions of existing ones are both handled this way, in the student's format, by `/law-student:outline-builder [subject]`.